A freelance translator is thinking about linking her meeting recordings to Claude, and she has two questions. Will she need to learn a search syntax? And when does Claude actually look at her material?

The Wispr Flow listing in the Claude marketplace answers both. Once Wispr Flow is connected, it says, Claude can query the user's Wispr Flow account in natural language and surface the right meeting, transcript or note when it is needed. Ordinary sentences are therefore enough, such as a request to find the call where a client described the tone they wanted.

On the second question, the listing states: "Everything stays tied to your account, accessed only when you ask." By the listing's description, her material stays attached to her own Wispr Flow account, and Claude reaches it in response to her requests.